Before anyone on his team installs an add-on, Marcus, an engineering manager at a logistics firm, likes to know who actually made it. An analyst has asked to use a tool that answers questions about company data, and Marcus wants to check whether the maker is who the listing says it is.

The tool is Analytics Agent, a plugin made by Atlan. Its page in the Claude marketplace shows a field called the developer tier, and for this plugin the tier is Verified. The marketplace defines the label this way: "Verified plugins come from developers whose identity Anthropic has verified." For Marcus, that means Anthropic has verified the identity of the developer behind Analytics Agent. The definition speaks to the developer's identity, which is the question he set out to answer.